A project tag key is matched without regard to case in a Usage and Cost Analytics API report request, whereas a tag value has to match case exactly. If an organization stores the key `cost_code` with the value `CC-4410`, then `Cost_Code` reaches the key but `cc-4410` misses the value. Rows in the report show the key as stored, which may differ from what the request sent, so code should look up a row's tag value under `cost_code`. This applies to the beta `analytics-usage-cost-2026-08-24`.